**I'm the Primary Owner of our Claude Team organization. Members have an "Export data" button and I don't. How do I export?**

That's expected behavior. Primary Owners of a Claude Team or Enterprise organization don't see the "Export data" button in their personal settings, so you won't find it under Settings > Privacy. Your route is Organization settings > Data and privacy, where you export the data of the whole organization instead. The personal button is for other members, who can export their own chats once an Owner or Primary Owner turns on "Allow members to export their own data".